**Q: Which Claude Code settings file does the MCP denylist go in? And if two files have one, does the higher one wipe out the other?**

The `deniedMcpServers` key, which blocks specific MCP servers, is accepted in all four settings files: user (`~/.claude/settings.json`), project (`.claude/settings.json`), local (`.claude/settings.local.json`), and the managed settings that an organization deploys. For servers that users add, neither file replaces the other. Claude Code merges the entries from every file into a single denylist. If you are an administrator and want entries that users can't remove, deploy those entries in managed settings rather than in a user, project or local file.